**How to cite-check a draft under the brief-section-drafter skill**

Anthropic's claude-for-legal repository on GitHub contains a litigation-legal plugin, and its brief-section-drafter skill sets a procedure for cite-checking, which means comparing each citation with the material it points to. The procedure applies whether Claude, another skill or a reviewer does the check, and the check must be exhaustive, not selective.

1. **Extract on the first pass.** Read the whole document and list every citation: cases, statutes, regulations, record cites and secondary authority. State the total as "Found [N] citations."
2. **Check on the second pass.** Compare each listed citation with the authority or record passage it cites. Sampling is not allowed.
3. **Test for partial support.** The skill calls this the hardest error to catch: a cite that backs part of a claim but not all of it. Read the proposition the brief makes, read what the cited material actually holds, and compare the two element by element.
4. **Label unreadable material honestly.** If the text cannot be obtained, write "could not check" and never "confirmed." The skill treats a false assurance that a cite is fine as worse than an admitted gap.
5. **Report coverage at the end**, using this template:

> "Checked [N] of [M] citations. [K] could not be retrieved — verify manually. [J] confirmed. [I] flagged as potential miscitations. [H] flagged as misgrounded (cite exists but doesn't support the proposition)."

The template separates five counts. One gives the number checked out of the total, and the others give the citations that need manual verification, those confirmed, the potential miscitations and the misgrounded cites. A misgrounded cite is real but fails to support the proposition attached to it.